User profile IDs become a condition of service once Enterprise Frontier Safeguards (EFS) is on in a Claude Platform workspace: Anthropic can refuse requests that don't carry an approved ID. So, for an existing workspace that already carries traffic, prepare before enabling EFS. Get the user profiles of that workspace's customers approved, send their IDs, and move any other traffic out of the workspace.